**How Agent Skills reach Claude's context window**

An Agent Skill is a directory of instructions, code and reference material that Claude uses when a request calls for it. Claude doesn't read the whole directory up front. It loads the content in three stages, a design called progressive disclosure, so that the context window holds only what is relevant at that moment.

The first stage is Level 1, the metadata. It consists of the `name` and `description` fields in the Skill's YAML frontmatter. Claude always loads these at startup, whether or not the Skill ends up being used, at a cost of about 100 tokens for each Skill.

The second stage is Level 2, the instructions. These form the main body of the Skill's `SKILL.md` file and carry procedural knowledge: workflows, best practices and guidance. They cost under 5k tokens, and that cost arrives only when the Skill is triggered. Triggering happens when a request matches the Skill's description. At that point Claude uses bash to read `SKILL.md` from the filesystem, and the body enters the context window for the first time.

The third stage is Level 3+, the resources and code bundled beside `SKILL.md`. These files are loaded as needed and cost no tokens until Claude accesses them. A reference file enters context when Claude reads it. A script is handled differently: Claude runs it through bash, and only its output enters context.

Consider an agent with ten Skills installed. Their metadata occupies roughly 1,000 tokens from the start. If a request matches one Skill, that Skill's `SKILL.md` body is added, while the other nine remain represented only by a name and a description.